Last Monday a crossword app corrected its clue-difficulty rater, but the puzzle-building agent that consults it keeps returning the old, too-generous ratings. The developer is puzzled, because the link between the two never named a particular edition.

This is expected in Claude Managed Agents, which is in beta. Updating an agent doesn't change any other agent that lists it in the `predefined_agents` list of `subagents` or `workflows`. The puzzle builder goes on delegating to the rater version it already references. Leaving out `version` offers no way around this: such a reference is set to whichever version was latest at that moment, and it doesn't follow later ones.

The remedy is a second update, sent to the puzzle builder. That update must include the `predefined_agents` list so that it references the rater's new version. Every other agent that lists the rater needs the same update.